A support engineer named Tomás has been handed a colleague's Ruby chatbot and asked to demo it tomorrow. He wants to know what will appear on screen after he presses Enter. The program is the Ruby client from the Model Context Protocol (MCP) "Build an MCP client" tutorial, started like this:

```bash
bundle exec ruby client.rb path/to/server.rb
```

On startup it does three things in order. It connects to the MCP server named on the command line, it lists the tools that the server makes available, and it opens an interactive chat session. In that session Tomás types queries at the `Query:` prompt, sees tool executions, and reads Claude's responses. Typing `quit` ends the session. The chat opens only when `ANTHROPIC_API_KEY` is set; otherwise the client prints a message about the missing key after connecting and exits.